Two colleagues at a travel startup are confused about which tool to pick. Priya, a product manager, wants to explore app data through back-and-forth questions. Kenji, a backend developer, plans to write software on top of the same vendor's programming interface. They have heard that the vendor, AppTweak, offers more than one AI plugin.

The AppTweak plugin for Claude includes a skill named apptweak-guidance that addresses this confusion. It explains the two AppTweak AI plugins. The first is the AppTweak plugin itself, which is for interactive analysis of AppTweak data. The second is AppTweak API, which is for developers building on the AppTweak API.

By that split, Priya's exploratory questions belong with the AppTweak plugin, which she can get through "Add to Claude" on its marketplace listing. Kenji's development work matches the description of AppTweak API.